**Q: Does a Claude API tool definition have a slot for sample arguments?**

Yes: `input_examples`. Add it to the tool definition as an array of example input objects. Each object must be valid against that tool's `input_schema`, the JSON Schema for its parameters. Consider it for complex tools, meaning those with nested objects, optional parameters or format-sensitive inputs. Here one example includes the optional `filters` object and the other omits it:

```json
{
  "name": "search_orders",
  "description": "Search orders by customer, with optional filters.",
  "input_schema": {
    "type": "object",
    "properties": {
      "customer": { "type": "string" },
      "filters": {
        "type": "object",
        "properties": { "status": { "type": "string" } }
      }
    },
    "required": ["customer"]
  },
  "input_examples": [
    { "customer": "C-1042", "filters": { "status": "shipped" } },
    { "customer": "C-2210" }
  ]
}
```

An example without `customer` wouldn't qualify, since the schema requires it.